A property-management company runs its maintenance dispatcher on Amazon Bedrock. The developer plans to move it to Managed Agents and still have Claude reconsider after each contractor lookup, and he asks whether the current platform covers that.

Reasoning between tool calls is interleaved thinking. Amazon Bedrock and Amazon Bedrock (bedrock-runtime) each list it through the Messages API alone. Three platforms list it through Managed Agents:

- Claude API
- Claude Platform on AWS
- Claude Models on Google Cloud (Anthropic managed)

In Managed Agents, interleaved thinking is always on, because it belongs to adaptive thinking and Managed Agents sets that. The developer can stay on Amazon Bedrock and use the Messages API, or pick one of the three platforms. Model lists vary by platform; Claude Opus 5.5 is one model listed for Managed Agents on all three.